**Comparison: three marketing skills in HubSpot Skills - Automations.app**

The Claude marketplace lists a plugin named HubSpot Skills - Automations.app. Its listing describes it as "Agent Skills for HubSpot CRM, lifecycle stages, audience segmentation, marketing email, campaigns, workflows, sales pipelines, Service Hub tickets, and revenue reporting." Three of its skills look at marketing activity, and each has a separate subject.

| Skill | Action | Subject | What it examines |
|---|---|---|---|
| `hubspot-forms-and-lead-capture` | Audit | HubSpot forms | Lead capture conversion, consent fields, campaign source mapping |
| `hubspot-email-performance` | Diagnose | HubSpot marketing email | Delivery, clicks, unsubscribes, downstream conversion |
| `hubspot-campaign-attribution` | Audit | HubSpot campaign attribution | Sourced and influenced reporting, credited pipeline or revenue |

The listing uses the verb "audit" for the forms skill and the attribution skill, and the verb "diagnose" for the email skill.

Conversion is named in two of the three descriptions. In `hubspot-forms-and-lead-capture` it is lead capture conversion, reviewed together with the forms. In `hubspot-email-performance` it is downstream conversion, meaning conversion that comes after the email, and it is considered next to delivery, clicks, and unsubscribes.

Campaigns also appear twice. The forms skill checks campaign source mapping as one item in its audit, alongside consent fields. The attribution skill makes campaigns its main topic. Attribution is the assignment of credit for results, and `hubspot-campaign-attribution` audits that credit, including sourced and influenced reporting and the pipeline or revenue that is credited.

Of these three skills, only `hubspot-campaign-attribution` has a description that mentions pipeline or revenue, and only `hubspot-forms-and-lead-capture` has one that mentions consent fields.